Claude's Finance plugin, one of the pre-built plugins Anthropic publishes, is tailored to a team through a customize session. Connect your ERP or data warehouse. Share your chart of accounts, materiality thresholds, and close calendar. Point Claude at last period's close package and your memo template as reference documents. Afterward, the `/variance-analysis` skill decomposes by your drivers and flags what crosses your thresholds, while the `/reconciliation` skill produces workpapers in your format.